# Review comments: OAuth server for a Claude connector

A developer submitted this summary of the authorization server behind a remote MCP server that people will use in Claude:

```text
Loopback matching:      port ignored for 127.0.0.1; exact match for localhost
Body parser, /register: application/json
Body parser, /token:    application/json
Invalid refresh token:  invalid_request
```

**Loopback matching: change requested.** Ignoring the port for `127.0.0.1` is what RFC 8252 section 7.3 requires, but it covers only half of what Claude Code needs. Claude Code's Client ID Metadata Document (`https://claude.ai/oauth/claude-code-client-metadata`) lists `http://localhost/callback` alongside `http://127.0.0.1/callback`. Drop the port from the comparison for `localhost` too. RFC 8252 section 8.3 discourages `localhost`, yet Claude Code works only if the match is applied there.

**`/register` parser: correct.** Dynamic client registration, where Claude registers itself as an OAuth client, uses `application/json` per RFC 7591 section 3.1.

**`/token` parser: change requested.** Reusing the JSON parser here is the mistake. Claude sends the initial token exchange and its refresh requests with this header, following RFC 6749 section 4.1.3:

```http
Content-Type: application/x-www-form-urlencoded
```

Some web frameworks parse only JSON bodies by default. If yours does and the endpoint returns `415 Unsupported Media Type`, register a form-urlencoded body parser. The two endpoints take different content types, so check each separately instead of assuming one parser handles both.

**Refresh error code: change requested.** When a refresh token is no longer valid, return `invalid_grant`, the RFC 6749-compliant code. Neither `invalid_request` nor a custom code is acceptable here; using the compliant code is one of the steps that avoids refresh failures in Claude.